**Questions and Answers on the Teable Plugin for Claude**

**Where does the plugin sit in the Claude marketplace?**
The Teable plugin appears under two categories: Code and Databases.

**What does its Verified label mean?**
Verified is the plugin's developer tier. A plugin with this label comes from a developer whose identity has been verified by Anthropic.

**Can it be used to make an app?**
Yes. The plugin includes a component called teable-app-builder, which is for building a Teable app, changing it, running it and publishing it.

**What counts as a Teable app here?**
The term refers to an App Builder app, which is Next.js on Teable data.

**How does teable-app-builder differ from using the in-app chat?**
The work happens from the user's machine with the `teable` CLI, a command-line interface, instead of through the in-app chat.

**If an app contains an AI step, does Claude write its output?**
No. The plugin's listing says that the AI steps in apps run on AI models operated by Teable, and that those models, rather than Claude, write the results.

**Which other Teable features does that apply to?**
The listing names AI fields, routines, App Builder and the AI steps in automations alongside the AI steps in apps. All of these, it says, run on the AI models that Teable operates.